**No `invalid_scope` in the logs after the scope test**

You ran the allowed agent with a test vault whose credential adds one existing scope that the agent can't have, and the servers' logs for that session ID lack `cause` `grant_refused` with `answer` `invalid_scope`. The test can still pass, but only if the authorization server's administrator confirms issuing the token without that scope. The companion test has no such alternative: an agent unknown to the authorization server, using the same entry and vault, must log `grant_refused` with `invalid_grant`. These are the refusal checks for workload authorization grants (beta) in self-hosted Claude Managed Agents.